Months after restricting his bot to a fixed list of people, a bicycle shop owner hires a mechanic who needs access too.

In the Telegram plugin from Anthropic's claude-plugins-official repository, that locked state is the `allowlist` policy. The `/telegram:configure` skill gives two ways to add someone once it is on.

The first uses the new person's numeric Telegram ID. The mechanic can get it by messaging @userinfobot and then give it to the owner.

The second is to reopen pairing briefly. The owner runs `/telegram:access policy pairing`, the mechanic DMs the bot and receives a code, and the owner approves it and switches back:

```
/telegram:access policy pairing
/telegram:access pair <code>
/telegram:access policy allowlist
```

These policy changes take effect immediately, because the server re-reads `access.json` on every inbound message.